**Q: What exactly happens when an `ant` command hits an API error? I'm writing the failure branch of a shell script.**

There are two signals to work with. First, when the Claude API returns an error, the `ant` CLI exits with code 1. Second, it prints diagnostics: the request's method and URL and the response status, followed by the response body. Every part of that goes to stderr, so redirect stderr if you want to keep it:

```bash
if ! ant beta:agents retrieve --agent-id agent_011CZZVDfwpymJkThABEftc3 2> error.log; then
  cat error.log
fi
```

No agent has that ID, so the log starts with the line `GET "https://api.anthropic.com/v1/agents/agent_011CZZVDfwpymJkThABEftc3": 404 Not Found`, and the response body comes after it.